An engineer at a retail group is mapping which credentials can open the conversations that Anthropic flagged for review in its shopping assistants. His spreadsheet lists only the access token that the review tool uses, and he assumes nothing else can read that text.

The list may be incomplete. With the Safety Cases API (beta, part of the Compliance API) on Claude Platform, getting an access token is the route to reading a flagged message, but other keys can have access too. In some organizations, keys with the `read:org_audit` scope can read Safety Cases' flagged messages, and so can keys with `read:compliance_user_data`.

Reach can also be wider than one organization: some of these keys reach the flagged messages of every organization under their parent organization. His map should include keys holding either scope, since this holds in some organizations and for some keys.